`Only roles with Claude Tag access` is the Enterprise plan's restrictive option for `Who can tag Claude`, the setting that decides who may use Claude Tag (Claude working in a team's Slack channels). It admits Slack users who have connected a Claude account in the organization and whose role grants the Claude Tag in Slack capability. Every built-in Enterprise role already grants that capability, so in an organization without custom roles the option does no more than limit Claude Tag to the organization's members. A narrower audience requires a custom role that grants or withholds the capability.